**I'm writing a parser for the Compliance API's organization listing. What's the outer shape of the JSON?**

A response from `GET /v1/compliance/organizations` in Anthropic's Compliance API has three top-level fields. `data` is the array of organization objects. `has_more` is a boolean that says whether more records exist beyond the current result set. `next_page` is an optional string or null that holds the token for the next page, so your parser should cope with it being absent or null.

```json
{
  "data": [
    {
      "created_at": "2025-03-12T18:22:41.123456+00:00",
      "name": "Acme Corp",
      "uuid": "a1b2c3d4-e5f6-4789-a012-3456789abcde",
      "organization_type": "claude_enterprise"
    }
  ],
  "has_more": true,
  "next_page": "cGFnZV90b2tlbl9leGFtcGxlXzE3MzQ1Njc4OTA="
}
```